# Troubleshooting: HTTP 400 with error `-32020` or `-32001` from an MCP server

**Symptom.** A POST request to a Model Context Protocol (MCP) server over the Streamable HTTP transport fails with status 400 and error code `-32020` or `-32001`.

**What the code means.** Both numbers have stood for `HeaderMismatch`. SEP-2243, the proposal that mirrors JSON-RPC fields into HTTP headers (created 2026-02-04), assigned `-32001`. After the SEP became Final, the error-code allocation update in PR #2907 reassigned `HeaderMismatch` to `-32020`. Code written against the current specification should use `-32020` wherever the SEP says `-32001`.

**Cause 1: `Mcp-Name` is absent.** This standard header mirrors `params.name` or `params.uri` on `tools/call`, `resources/read` and `prompts/get` requests. If the body holds `"params": {"name": "foo"}` and no `Mcp-Name` header arrives, the server MUST reject the request. Send `Mcp-Name: foo`.

**Cause 2: a custom header is absent.** A tool parameter marked `"x-mcp-header": "Region"` is mirrored into `Mcp-Param-Region`. A body containing `"region": "us-west1"` with no such header MUST be rejected too. Send `Mcp-Param-Region: us-west1`.

**Cause 3: Base64 padding is broken.** Encoded values sit between `=?base64?` and `?=`. The value `=?base64?SGVsbG8?=` has invalid padding, and the server MUST reject it. The correctly padded form is `=?base64?SGVsbG8=?=`.

**If the 400 came from a proxy or gateway.** In all three cases an intermediary MAY reject the request itself with a 400 status code, so the rejection does not always come from the server.

**If behavior differs from SEP-2243.** The SEP is kept as a historical record of the accepted design. The up-to-date requirements are in the current MCP specification.